**Q: I assumed a Claude Managed Agents session gets exactly one memory store, so I've been cramming everything into it. Is that right?**

That assumption is wrong. A single Claude Managed Agents session can attach up to eight memory stores, which are sets of files that persist between sessions and are mounted at `/mnt/memory/{store-name}` in the agent's environment. Each attached store has its own access level, either `"read_write"` or `"read_only"`, set on that store's entry in the session's `resources` list.

You can therefore split content by purpose. One customer's preferences can live in a store the agent updates, while shared product guidance sits in a separate store attached as read-only. Memory stores belong to the Claude Managed Agents public beta, and the API may change before general availability.